A university on Claude Enterprise assigns one add-on differently to dozens of departmental groups. The administrator's export always stops at 20 rows, and she has been filling in the rest by hand.

Twenty is the default page size of List Plugin Installation Settings in the Claude API's Plugins API. The `limit` query parameter sets items per page and accepts 1 to 100. Each response contains `data`, the array of installation settings, and `next_page`, which is a string token or null. To fetch the following page, she passes that token as the `page` query parameter, which has a maximum length of 2048:

```bash
curl "https://api.anthropic.com/v1/organizations/plugins/$PLUGIN_ID/installation_settings?limit=100&page=page_MjAyNi0wOS0xNlQxNDowNTowOVo" \
    -H 'anthropic-version: 2026-10-21' \
    -H "Authorization: Bearer $ANTHROPIC_API_KEY"
```

Her export should repeat the request with each new token until `next_page` is null.